Going from an individual Claude Console account to Admin API access begins with setting up an organization. Until that is done, the account has no way to create an Admin API key, the credential used for Admin API endpoints such as the legacy `/v1/organizations/cost_report`. The place to do it is inside the Claude Console, on the Organization settings page (`platform.claude.com/settings/organization`).